Missing cost codes on a Claude project that was upgraded on or before November 30, 2026 may simply need to be added again by the project's creator. The normal behavior is that codes carry over, because the upgrade copies them. This applies to project tags, a beta feature on Claude Enterprise plans, when a project moves to the new version of projects (beta). Spend counts toward a tag only once the tag takes effect, which takes about two hours.